`syntax error near unexpected token '<'` during a Claude Code install means that the install script came back as HTML instead of a script. Several other messages share that cause: `< was unexpected at this time` in CMD, `The term 'System.Xml.XmlDocument' is not recognized`, parse errors from `Invoke-Expression` or `iex` that quote HTML tags or CSS, and `ParserError` with `ParseException`. All of them belong to the "install script returns HTML" problem.